**Letting a capped session continue without losing the limit**

Suppose a Claude Managed Agents (beta) session has paused at its spending limit with work left to do. You can change the limit to a different amount or take it off. Taking it off cannot be reversed, because no new limit can be set on that session once the old one is gone, so change the amount if you still want a cap. This choice applies only where a session budget was set at creation, as an unbudgeted session can never gain one.